Before lunch, Fatima, a data analyst at a museum, submitted a large set of exhibit captions for Claude to shorten. She closed her notebook with only the job's identifier written down, and now she wants to know whether the work is done.

That identifier is enough. Her job is a batch in the Message Batches API, which runs Messages requests asynchronously. The Claude Cookbook's batch processing tutorial (October 8, 2024) checks a batch's current state with the Python SDK call `client.beta.messages.batches.retrieve(batch_id)` and then reads `processing_status` on the returned object.

```python
import anthropic

client = anthropic.Anthropic()
batch_id = "msgbatch_01GgqTz9XzriGNHzTSGZsJJ8"

batch_update = client.beta.messages.batches.retrieve(batch_id)
print(f"Status: {batch_update.processing_status}")
```

Fatima replaces the example ID with her own batch's `id`. In the tutorial's run, this status read `in_progress` while requests were being processed and `ended` afterward.